Catching an out-of-bounds sandbox sooner would mean proving it as soon as its policy revision changes and stopping it if it exceeds the signed ceiling on its network access. In Anthropic's openshell-policy quickstart that does not happen yet: hand-approved rules, a tightened ceiling and altered gateway settings go unnoticed until the affected session receives another work item. The architecture document sees a natural place for the earlier check in a component that enumerates all sandboxes already, the reviewer loop.